`cache_read_input_tokens` and `cache_creation_input_tokens` are the usage figures a cost profile inspects to see what prompt caching is doing in a Claude API application in practice. They are read alongside a check of the request code for existing `cache_control` breakpoints. The code tells the reviewer whether breakpoints have been placed, and the two token counts tell what actually results. Prompt caching is a free-win lever, lowering cost without lowering output quality, and it is meant to stay on permanently.